**Q: I turned on `disableBundledSkills` in Claude Code, yet `/doctor` still works. Bug?**

That's the intended behavior. The `disableBundledSkills` setting turns off the bundled skills, meaning the prompt-based skills that come with Claude Code, but `/doctor` is an exception. The `/doctor` setup checkup stays typable even when the setting is on.

Hiding it takes a separate step, and you have two options:

- Set the `DISABLE_DOCTOR_COMMAND` environment variable.
- Add a `skillOverrides` entry of `"doctor": "off"`.

Either one hides `/doctor`, so you only need to pick one of them.